**Why a connector stays in the library after removal from Claude Tag**

An admin may remove a connector from Claude Tag and still see its entry at `claude.ai/admin-settings/connectors`, the **Connectors** page that holds the organization's connector library. This is expected for the **MCP Connector** credential type, which draws on that library. Registering a new connector from the Claude Tag form puts it in the library as well as in Claude Tag, and the library entry outlasts the Claude Tag connector. The option that does the registering is **Add custom connector…**.